**Keeping a UGC avatar authentic in QuickDesign**

Preserving an avatar photo's lighting, grain and lo-fi look for UGC (user-generated content) depends on how the prompt opens. The QuickDesign skill (anthropics/claude-plugins-community) gives three rules: begin with edit wording such as `Edit @Image1: add ...` or `Take @Image1 as-is and only change ...`, omit scene details the reference already shows, and remove quality-upgrade phrases ("photo-realistic", "studio quality", "8K") because they trigger regeneration. The failure being avoided is a new, AI-looking image merely inspired by the first reference. The skill says an opening like "Compose a vertical 9:16 UGC selfie frame using two reference images..." causes it in Nano Banana 2 (Gemini 2.5 Flash Image).